Who makes the call is a quick way to tell two Claude Enterprise features apart. If the organization or its security vendor runs an HTTPS endpoint that receives requests from Anthropic and answers with allow or deny verdicts, the integration is Inference hooks, and that endpoint is known as the AI security server. If the organization instead sends its own requests to Anthropic's API to pull data such as chats or session transcripts, the integration is the Compliance API.